Over months, Lena has pre-approved many shell commands in Claude Code. Now that she works in auto mode, she doesn't want those old approvals to let commands slip past review, and she'd rather not delete the list.

Setting `autoMode.classifyAllShell` to `true` does what she needs. It turns off the Bash and PowerShell rules in `permissions.allow` while the auto mode classifier, the check that blocks or allows actions, reviews commands. A command that Claude runs then can't skip the classifier by matching one of those rules.

```json
{
  "autoMode": {
    "classifyAllShell": true
  }
}
```

The key goes in user or managed settings and defaults to `false`. It requires Claude Code v2.1.193 or later, and it works differently in a Code Mode session.